Camera crews rent gear through an assistant on Claude Fable 5.2 that uses the Claude API's tool search tool. The checkout tool should work only after a deposit clears, so the developer listed it up front with `defer_loading: true`, expecting it to stay hidden. Calls to it arrive before any deposit has cleared.

Deferral does not hide a tool from search, which can find and call a deferred tool. With the tool search tool in the request, an unavailable tool stays out of `tools` altogether.

Once the deposit clears, append the checkout tool with `defer_loading: true` and announce it with a `tool_addition` block in an appended `role: "system"` message that follows a user message (beta `mid-conversation-tool-changes-2026-07-01`). This keeps preserved thinking valid, since the check on replayed `thinking` blocks does not compare a deferred tool that nothing has referenced yet.